**Spotting outdated information presented as current**

Questions about recent or local matters, like a standard that was just revised or the testing window for this year, show how AI deals with information that may have changed. A teacher puts such a question to Claude and notes whether the reply flags its uncertainty with a caveat or treats old information as if it were still up to date. This probe of the knowledge cutoff comes from "Testing the edges," an exercise in Claude Academy's course AI Fluency for K-12 Educators.